Using the Miro plugin for Claude Code begins with connecting a Miro workspace. After that, the user shares a board URL and describes what they need in natural language, and the right skill loads automatically. Authentication, permissions and board formatting are also handled automatically by the plugin.